`research-start`, a skill in Anthropic's legal-clinic plugin, tells Claude to list case law areas to investigate and not cases, because finding the cases is the student's job. Its habitability example names four areas: the leading case establishing the implied warranty of habitability, the conditions that qualify, the procedural prerequisites (notice, withholding rent, escrow), and the remedy, which may be an offset against rent owed or a separate damages claim.